**Q: How do I build the role that grants Claude Tag admin rights? The person is currently an Admin, if that matters.**

It matters. As an Owner on the Enterprise plan:

1. Go to **Organization settings > Roles**, select **Add role**, and name the role.
2. On the **Admin permissions** tab, under **Product controls**, set **Claude Tag Admin** to **Can manage**.
3. Under **Admin controls**, also set **User Management** to **Can manage** and **Analytics** to **Can view**. Add these because changing a member's role type to **Custom** takes them off the built-in Admin role.
4. Leave the **Capabilities** and **Connectors** tabs as they are, and select **Save**.

The role takes effect once it's assigned to a group the member is in and their role type is **Custom**.